To have each interactive Claude Code session reachable from your phone or browser as soon as it starts, turn on auto-connect for Remote Control. In Claude Code, run:

```
/config
```

Then find **Enable Remote Control for all sessions** and pick `on`. Picking `off` disables auto-connect in your user settings, and the third value, `default`, defers to your organization's admin default or Claude Code's own. VS Code extension users find the identically named setting under Settings in the command menu. An auto-connect setting exists in the Desktop app as well.